**Shouldn't a session fail outright when its MCP server is unreachable?**

*Our internal MCP server went down, and the agent on self-hosted Claude Managed Agents carried on without those tools.*

It doesn't fail; the session continues without that server's tools. To get them back:

1. Fix the connection or authentication failure. Since this MCP server is inside your network, check that your Managed Agents server is allowed to reach a private address.
2. Send the session a message, because most failed connections are retried on each turn.
3. If the tools haven't returned, start a new session. Some failures are never retried.

If the failure was a `401` error, give the new session a vault that holds the MCP server's credential.